The Policy Redraft Memo from the policy-redraft skill in Anthropic's claude-for-legal regulatory-legal plugin closes with five next-step options. The user can apply the redraft and get sign-off, or get more information on a specific change that needs more grounding. The user can escalate to the owner or GC if the redraft raises something above the policy owner's authority. Watch and wait adds a revisit note to the gap tracker when the rule's status is uncertain or the policy owner is unavailable. The fifth option is something else, which the user describes.